`transit_buffer_days` is the renewal-tracker skill's allowance for the time a cancellation notice spends in delivery. The skill, part of the commercial-legal plugin in Anthropic's claude-for-legal repository, gives 0 for electronic notice, 5 for domestic certified mail and 10 for international registered post, or whatever the contract specifies if it does. In the upcoming-renewals report, a detail column shows `cancel_by_effective`, `notice_method` and `transit_buffer_days`, so the reader can see the delta and challenge the buffer.